**Assigning and unassigning entities on a Zoom Phone device**

When an app assigns an entity to a Zoom Phone device, the API call falls under a write scope, and when it unassigns the entity, the call falls under a delete scope. According to the granular OAuth scopes reference in the Zoom plugin (anthropics/knowledge-work-plugins), neither call uses the plain `device` resource. Assignment maps to `phone:write:device_extension` and unassignment to `phone:delete:device_extension`, each ending in `:admin` or `:master`.

```
phone:write:device_extension:master
phone:delete:device_extension:admin
```